A customer who looks in their own Amazon S3 or Google Cloud Storage bucket right after test requests pass through their linked Claude Platform workspace may not see anything new yet. Some waiting is possible, and the company serving the customer is meant to say so ahead of time: new Enterprise Frontier Safeguards objects can need time before they show up in a customer-held bucket.